**I assumed every MCP server in Anthropic's Bio-Research plugin works without extra downloads. Does that include 10X Genomics?**

It does not. The Bio-Research plugin lists two optional MCP servers that need a separate binary download from their GitHub releases pages. One is 10X Genomics txg-mcp, under the placeholder `~~genomics platform`, which covers cloud analysis data and workflows; its releases are at https://github.com/10XGenomics/txg-mcp/releases. The other is ToolUniverse, under `~~tool database`, which offers AI tools for scientific discovery from Harvard MIMS; its releases are at https://github.com/mims-harvard/ToolUniverse/releases. Both are optional additions.